**Q: Which jobs does Oneteam say its Claude connector is meant for?**

Oneteam names four in its Claude marketplace listing: onboarding new hires, keeping frontline teams informed, spinning up training, and turning platform data into clear reports. It says all of this can be done from the conversation with Claude. The connector's listed features correspond to those uses. Claude can invite members by email, publish or schedule organisation messages, create academy courses with content and quiz modules, and query engagement metrics and survey results on Oneteam's Employee Experience Platform.